Before touching a tangled billing module, a senior developer wanted Claude Code to lay out an approach first. His habit was to paste a long boilerplate paragraph asking it to slow down and consider the steps.

Claude Code 0.2.44, released on April 2, 2025, offered a shorter route. Users could ask Claude to make a plan with thinking mode simply by saying "think", "think harder" or even "ultrathink". The word went into the ordinary prompt:

```text
think harder and make a plan for splitting the billing module
```

Two later Claude Code releases built on this. Version 0.2.102 (May 5, 2025) improved the reliability of thinking triggering, and version 1.0.8 (June 2, 2025) added support for triggering thinking in non-English languages.